**Briefing: MCP Connectors for Financial Services Firms**

**Where connectors fit.** In its guide "Claude for the financial industry," Anthropic says Claude becomes specific to a financial services firm through three building blocks: connectors, skills and plugins. Connectors supply access to the firm's data, skills teach repeatable ways of completing specific tasks, and plugins package skills, subagents and connectors together so that they can be installed for a specific job.

**How they work.** An MCP Connector links Claude to one specific data source using the Model Context Protocol (MCP). MCP is an open standard, and it lets Claude query the provider's system directly rather than rely on an uploaded copy of the data. According to Anthropic, this matters for firms that have strict data-residency or entitlement requirements.

**Which ones Anthropic lists.** The guide groups the MCP connectors relevant to financial services firms into six categories.

| Category | Connectors |
|---|---|
| Credit and risk data | Dun & Bradstreet, Moody's, Verisk |
| Market and company data | Daloopa, FactSet, Fiscal.ai, LSEG, MSCI, Morningstar, PitchBook, S&P Capital IQ, FMP |
| Industry research and expert networks | GLG, Guidepoint, IBISWorld, Third Bridge |
| News and real-time feeds | Aiera, MT Newswires |
| Diligence and data rooms | Chronograph, Egnyte, SS&C Intralinks |
| Productivity and collaboration | Asana, Box, Google Workspace, Microsoft 365, SharePoint, Slack |

Market and company data is the largest group, with nine entries. News and real-time feeds is the smallest, with only Aiera and MT Newswires. SharePoint appears as its own entry alongside Microsoft 365 under productivity and collaboration.